A data pipeline debugging agent runs `cat` on an enormous CSV, and the output swamps the conversation. Another time, a command never returns. The developer needs limits on what shell commands can do to the agent loop.

With the Claude API's `bash_20250124` tool, Anthropic's orchestration mode example executes commands locally, and its Python handler sets those limits. Each command runs with a timeout, stdout and stderr are combined, and long output is cut so that a runaway command can't flood the context window.

```python
BASH_TIMEOUT_SECONDS = 60
TOOL_RESULT_MAX_CHARS = 8000

output = (proc.stdout + proc.stderr).strip() or "(no output)"
if len(output) > TOOL_RESULT_MAX_CHARS:
    output = (
        output[:TOOL_RESULT_MAX_CHARS]
        + f"\n(truncated at {TOOL_RESULT_MAX_CHARS} chars)"
    )
```

Here `proc` is the result of `subprocess.run`, called with `timeout=BASH_TIMEOUT_SECONDS`. The CSV dump would stop at 8000 characters, followed by a note that marks it as truncated.